**The credential that changes an MCP tunnel's CAs**

The ability to add a certificate authority (CA) to a Claude Enterprise MCP tunnel, or to revoke one, comes with the setup token. Its default lifetime is 1 day, and choosing 7 days under **Expires in** extends it. Because claude.ai displays the value a single time, the Owner copies it when creating it under **Setup tokens**. Engineers who choose **Your own server certificate** or **Your own CA** have no need for a setup token.